**Q: A teammate told me task budgets only work on Opus. We'd like to try Haiku or Sonnet on the Claude API. Are we out of luck?**

Your teammate is mistaken. On the Claude API, task budgets (an advisory token allowance for a full agentic loop) work with Claude Haiku 5.5, Claude Sonnet 5.6 and Claude Sonnet 5.5, among others. The complete list by family is:

- **Fable:** Claude Fable 5.2, Claude Fable 5.1, Claude Fable 5
- **Mythos:** Claude Mythos 5.2, Claude Mythos 5.1, Claude Mythos 5, Claude Mythos Preview
- **Opus:** Claude Opus 5.6, Claude Opus 5.5, Claude Opus 5, Claude Opus 4.8, Claude Opus 4.7
- **Sonnet:** Claude Sonnet 5.6, Claude Sonnet 5.5
- **Haiku:** Claude Haiku 5.5

The feature is in beta through the Messages API and requires the `task-budgets-2026-03-13` header. Cloud platforms have their own, shorter lists.